**Worked example: reviewing an Unreal plan for joining a Zoom meeting**

A developer drafts this plan for an Unreal project that joins Zoom meetings through the Meeting SDK wrapper:

1. Authenticate.
2. Initialize the wrapper SDK context.
3. Trigger the join through the wrapper API.
4. Enable the user's meeting controls.
5. Bind the wrapper event callbacks.

The plan can be compared with the Unreal join/start pattern in the Meeting SDK skill of the partner-built Zoom plugin, a Claude plugin in the anthropics/knowledge-work-plugins repository. That pattern lists four steps in order: initialize the wrapper SDK context, authenticate with a backend-provided short-lived token or signature, trigger join/start through the wrapper API, and bind wrapper event callbacks before user-interactive meeting controls.

Two items in the draft are out of order. Authentication belongs after initialization and before the join is triggered, so items 1 and 2 swap. The draft also leaves the credential unspecified, while the pattern calls for a short-lived token or signature supplied by a backend. Items 4 and 5 swap as well, since callbacks are bound ahead of the interactive controls.

The corrected plan reads:

1. Initialize the wrapper SDK context.
2. Authenticate with a short-lived token or signature from the backend.
3. Trigger the join through the wrapper API.
4. Bind the wrapper event callbacks, then enable the meeting controls.

One further check comes from the pattern's Blueprint/C++ guardrails: the developer confirms that each node or function used in these steps exists in the selected wrapper mode.